**Dream status `completed` (Claude Dreams API, beta)**

`completed` marks a dream that has finished. Dreams are asynchronous jobs in the Claude API's beta Dreams API that read a memory store and past sessions and write a reorganized version of the store. Once a dream has this status, its output memory store, identified by `memory_store_id` in the `outputs` array, holds the complete result. The status is final and doesn't change again, and the dream's `usage` token counts stop changing as well.